**What a channel needs before Claude can clone code**

Cloning a repository, reading its code and opening a draft pull request from a Slack request all depend on one thing being set up for the channel. In Claude Tag that requirement is the GitHub connection, listed as the Code connection. It is mandatory for this kind of work, and it gives Claude read access to the repositories that an admin granted for the channel along with the ability to open draft pull requests.